List Dreams (`GET /v1/dreams`), a beta endpoint of the Claude API, accepts three optional headers: `anthropic-version` (a string), `anthropic-beta` (an array of `AnthropicBeta` values) and `anthropic-workspace-id` (a string). The documented example requests set the first two as shown here.

```
anthropic-version: 2026-10-21
anthropic-beta: dreaming-2026-04-21
```